**How a debate practice simulator built by Claude is organized**

Claude can help a person prepare for a debate by building an interactive artifact, a tool that Claude creates during a conversation and the person then uses directly. Claude researches the strongest viewpoints against the person's position and turns that research into a practice environment, where the person defends their arguments and gets immediate feedback.

In the Claude Academy debate practice example, the result is a React artifact called the Debate Practice Simulator. It has three phases.

The *Research Phase* comes first. Claude writes a research brief that analyzes the 3 strongest opposing arguments, with evidence, and it creates an opponent persona that holds the opposing view.

The *Practice Interface* is where the exchanges take place. The opponent presents a challenge, the person enters a response, and Claude evaluates that response in real time for logic, evidence and rhetoric. A dashboard tracks strong arguments, weak responses and dodged questions. Difficulty is adaptive: the opponent presses harder when the person dodges and acknowledges a point when it is strong.

The *Analysis Phase* looks back over the session. It gives a performance breakdown across all three rounds, and a round-by-round history that shows each challenge, the response given and the evaluation it received. The opposition research brief also appears here, so the person can read Claude's analysis of the strongest counterarguments in the same phase as their own results.

This three-phase layout describes what Claude built in that example, in answer to a prompt that asked for practice on any topic against the strongest possible opponent.